**What a Claude profile does**

A Claude profile is a personal page tied to a username that the user chooses. The username takes the form of a unique @name. On that page, the user can share their artifacts, which is the Claude feature that Anthropic's changelog files profiles under. Claude profiles are in beta and come with the Max and Ultra plans, as of Anthropic's announcement on December 15, 2026.